A warehouse shift-scheduling tool uses Claude Opus 4.8 as its backup for declined requests. The developer inspects some backup responses and finds no thinking in them. Her requests never mention `thinking` at all.

This follows from how the beta client-side refusal fallback middleware builds a retry. It starts from the original request and resends it to the next model in the fallback list after `stop_reason: "refusal"`. If that request omits `thinking`, the fallback model uses its own default, and the default for Claude Opus 4.8 is no thinking.

To keep thinking on the retry, she states it on the original request:

```json
{"thinking": {"type": "adaptive"}}
```

A fallback entry that leaves out `thinking` keeps the request's value, so the setting reaches Claude Opus 4.8. The rule is the same in each SDK that has the middleware.